A support operations lead plans to point a wiki builder at his company's product documentation and worries about starting a job whose bill he cannot predict. He is using the knowledge-wiki quickstart in anthropics/claude-quickstarts, where `COOKBOOK_DOCS` names a folder of provenance-stamped `.txt` files to build from. No recorded figure exists for his folder, because only the default `core` tier of SEC filings was ever recorded. The notebook, `distill_documents_into_knowledge_wiki.ipynb`, covers that gap. For any other tier or for a user's own folder, it prints an estimate at list price before building anything. If the estimate exceeds his budget, the notebook stops there and the build does not begin. He can read the printed number first and decide how to proceed.